**How can I tell when Claude Opus 5.6 has declined a request? Is there a field I can check in Python?**

Yes. Claude Opus 5.6 runs safety classifiers that can decline a request, and the Messages API response marks this with `stop_reason: "refusal"`. With the Python SDK, test that field right after the call:

```python
response = client.messages.create(...)

if response.stop_reason == "refusal":
    # Handle refusal appropriately
    pass
```

To learn what kind of refusal it was, read `stop_details.category`, which holds the refusal category. The spelling depends on your SDK language: Java and PHP use `stopDetails.category`, while C# and Go use `StopDetails.Category`.